**Same pod name after the kill: did it work?**

Seeing a familiar name in the pod list doesn't mean that the old pod survived, because a new pod can reuse the name. After ending the processes in a self-hosted Claude Managed Agents sandbox pod on Kubernetes, look at the status: the pod should no longer show `Terminating`. The check repeats the command that you first used to find such pods and their nodes, which selects on `anthropic.com/role=sandbox`:

```bash
kubectl -n cma get pods -l anthropic.com/role=sandbox -o wide
```